**Walkthrough: following a document approval through the tool names of the Adobe Workfront plugin for Claude**

The Adobe Workfront plugin in the Claude marketplace lists its tools by name. Read in the order below, the names that start with `approvals_` trace the stages of a document approval. The order is only an illustration, and the purposes are read from the names.

1. **Locate the people and the project.** The names `approvals_find_user_by_name`, `approvals_find_team_by_name` and `approvals_find_project_by_name` cover lookups by name. Three more lookup tools are `approvals_get_current_user`, `approvals_get_projects_by_owner` and `approvals_get_adobe_region`.

2. **Locate the document.** Four tools concern documents. A version is sought by name with `approvals_find_document_version_by_name`, a document is fetched by version ID with `approvals_get_document_by_version_id`, and a project's documents are fetched with `approvals_get_documents_by_project`. The fourth is `approvals_resolve_document_scope`.

3. **Check or set up the approval.** Information on an approval comes from `approvals_get_approval_info`. Two tools create things here: `approvals_create_or_update_approval_workflow`, whose name covers both a new workflow and a change to an existing one, and `approvals_create_approval_from_template`. A stage is removed with `approvals_delete_approval_stage`.

4. **Follow up.** The plugin has two reminder tools, and their names differ in the recipients. One is `approvals_send_reminder_to_participants`, and the other is `approvals_send_reminder_to_undecided`.

This path touches 16 tools: six lookup tools, four document tools, four approval workflow tools and two reminder tools.